A hospital-supply ordering assistant has grown to cover dozens of vendor systems, and each one adds its own tool definition, the description that tells Claude what a tool does. Conversations now run out of room sooner, so the developer has started trimming descriptions by hand until they barely make sense.

Tool definitions are part of every Claude API request, and they count toward the context window alongside the system prompt and messages. One way to win that space back is the tool search tool, which defers tool definitions. Anthropic's guide titled "Manage tool context" covers further ways to reduce the context that definitions consume. For the ordering assistant, the tool search tool addresses the actual cause, which is the space taken by the definitions themselves, so the vendor tool descriptions can stay clear and readable.